**I keep getting a 400 from the Access Transparency transparency log. What should I check?**

These beta endpoints of the Claude Compliance API return `400` for problems in the request and for problems in enablement. Work through this list:

1. The `anthropic-version` value is blank, or names a version that isn't available.
2. `organization_id` is badly formed, or you left it out while using a parent-organization key.
3. You sent a query parameter the endpoint doesn't recognize, or an invalid value for one of its own parameters.
4. The Compliance API hasn't been enabled.
5. The Compliance API is on for your organization but off for its parent, while your key covers the whole parent organization.

The last one means that having the API enabled for your own organization doesn't rule out an enablement cause.